**Writing my own drop counter in Python for Claude preserved thinking. What key goes in the "seen" set, and what about redacted blocks?**

Key on the block itself. When a Claude API model with preserved thinking, such as Claude Fable 5.2, drops a replayed block under `drop_block`, the response's `input_transformations` entry carries a `path`. Resolve that `path` to the block in the request body you sent. Then use `signature` for a `thinking` block and `data` for a `redacted_thinking` block:

```python
def block_key(block):
    if block["type"] == "redacted_thinking":
        return block["data"]
    return block["signature"]
```

Keep one set per conversation and count a drop only when its key is new, since a failed block reappears on every later request that replays it.